Channel memory in Claude Tag, which is Claude working in a team's Slack workspace, is the set of notes that Claude keeps for a single channel. Every channel has its own, whether it is public or private, and Claude reads those notes while working in that channel. Memory follows places in the same way that access does, and it accumulates for the team rather than for any individual.